**Ticket router on the Claude API. How do I authenticate, both on my laptop and once it's a service?**

A ticket routing project needs a credential for the Claude API, and there is an option suited to each of those two situations. When the router runs as a service, Workload Identity Federation is one credential you can use. When you are working on your own machine, CLI sign-in is an option. A developer might therefore use CLI sign-in while trying out a classification prompt locally against historical tickets, and use Workload Identity Federation for the deployed service that classifies customer support tickets. The credential is one of the project's prerequisites, along with having the Anthropic SDK installed.